The Message Batches API, Anthropic's implementation of batch processing, is available on every Claude model. It accepts many Messages API requests in one submission and processes them asynchronously, handling each request independently. Its availability is listed as the Messages API with all models, so choosing a particular Claude model does not rule out batching. Certain options inside a batch are narrower than this: the extended output beta, for example, depends on the model.